**Can I keep async tools to the primary thread only? One of my subagents is on a model I haven't checked.**

Check that model before you go further. In Claude Managed Agents (beta), `async_tools` is a session setting that lets the agent work while tool calls run, and it covers the primary thread, subagents and the threads of workflow runs alike.

So model support is a requirement in more than one place. The main agent's model has to support async tools, and so does the model on every predefined agent that it lists for subagents or workflows. Beyond models, you need an agent environment and the latest version of the SDK or the CLI. The setting can't be changed once the session exists, so finish these checks before creating it.